**Q: Our Primary Owner accepted the BAA for Claude Enterprise, and now a colleague wants to try the newer design, slide and document tools. Are they included along with chat?**

No. Claude Design, Claude Slides and Claude Docs are beta features, and none of the three is covered under Anthropic's Business Associate Agreement (BAA). Coverage in Claude Enterprise is limited to specific listed features, so accepting the agreement doesn't extend it to every Claude product. Among the core chat features that are eligible are Chat, Voice, Web search, Research, and file creation and code execution, the last excluding network access and external sites.